While configuring a workspace for a recipe-planning chatbot, a developer changes several retention settings in the Claude Console, chooses his S3 bucket for transcripts, and clicks save. The save is rejected, and none of his edits go through. A colleague opening another workspace can't find the transcript option at all.

Both situations involve **Safety Case and Transcript storage**, a setting of Enterprise Frontier Safeguards (EFS, in beta) on the workspace's Data retention page on Claude Platform. It names the customer-owned bucket that receives the workspace's Transcripts and Safety Cases.

At save time, Anthropic verifies that the chosen bucket is set up for those files. A refusal stops the entire save, so the developer has to fix the cause and then save again.

The colleague should make sure the **Enterprise Frontier Safeguards** card is selected. If the setting is still absent from the page, the next step is to contact the Anthropic account team.